The founder of a healthcare software startup is planning to build on the Claude API. She has assumed that, before signing the HIPAA agreement with Anthropic, her company would first have to arrange for none of its data to be retained. On the Claude Platform, that assumption does not hold. Anthropic states that healthcare customers can sign a BAA (Business Associate Agreement) with no Zero Data Retention requirement. In other words, Zero Data Retention is not a precondition for the BAA on the Claude Platform, Anthropic's offering for accessing the Claude API and building products and agents. The founder can take the BAA off the list of items that depend on a Zero Data Retention arrangement.